Anyone who expects useful semantic search, meeting assets or transcript-rich recording content from the Zoom MCP server should first look at an account setting. In the Zoom web portal, the path is Admin → Account Management → Account Settings → AI Companion. According to the Zoom plugin's zoom-mcp runbook, in Anthropic's knowledge-work-plugins repository, the two features to confirm as enabled there are Meeting Summary and Smart Recording.